**Interview question with a model answer: reasoning about permission names**

*Question:* "On Claude Models on Google Cloud (Anthropic managed), Google Cloud IAM permissions are written as `resource.verb`. How far would you trust the name to tell you what a permission allows?"

*A strong answer:*

"The name gives me a first sort. There are 74 permissions covering 118 routes, and `get` and `list` are the read-only verbs. Since routes outnumber permissions, I check the mapping before I rely on a guess. Three cases show why.

"Messages has two routes and two permissions. `POST /v1/messages` takes `messages.create`, while `POST /v1/messages/count_tokens` takes `messages.countTokens`. Counting tokens may feel like a read, yet the Claude Viewer role has neither permission. Claude User and Claude Admin have both.

"Message batches keep stopping apart from removing. `messageBatches.cancel` authorizes `POST /v1/messages/batches/{message_batch_id}/cancel`, `messageBatches.delete` authorizes `DELETE /v1/messages/batches/{message_batch_id}`, and `messageBatches.create` authorizes `POST /v1/messages/batches`. `roles/claude.user` and `roles/claude.admin` carry all three, and `roles/claude.viewer` carries none.

"Skill versions are where a guess from the HTTP method fails. `POST /v1/skills/{skill_id}/versions` looks like a create and `DELETE /v1/skills/{skill_id}/versions/{version}` looks like a delete, but each one needs `skills.update`. `skills.create` is only for `POST /v1/skills`, and `skills.delete` is only for `DELETE /v1/skills/{skill_id}`."

*Follow-up:* "If my role holds the permission, can I always call the route?"

"Not always. Some of those 118 routes might be unavailable to my organization, so I'd check feature support as a separate step."